**Plain format instructions with retries**

A plain format instruction tells Claude in the prompt which structure its output should have. It is the first thing worth trying when a format-forcing prefill, a partial assistant message that constrained Claude to JSON, YAML or similar, has to go. Newer models reliably match complex schemas when told to, and the approach works especially well if the application adds retries. The migration applies to Claude 4.6 and later models and Claude Mythos Preview, which return a 400 error for a prefilled last assistant turn. Structured outputs remains available as the feature built for schema conformance.